**I assumed teleporting a cloud session always gives me the whole conversation locally. Why am I seeing a warning about compaction?**

The local copy can be incomplete when the session has been compacted. Compaction replaces the conversation with a summary. When a compacted cloud session loads from its last compaction, the messages that the compaction summarized aren't in the local copy. Claude Code 2.1.311 (October 26, 2026) improved both `/teleport` and `claude --teleport` to warn you when this happens. If you see the warning, don't expect to find those earlier messages in the local copy of the session.